**Stopping leftover helpers when the lead is done**

Helper agents that are still running when the lead delivers its answer have nothing left to contribute, so they are cancelled. In the September 18, 2026 Claude Cookbook notebook "Multi-agent teams under latency pressure and budgets", which is written in async Python, each helper and the progress printer is an asyncio task. All of them get `t.cancel()` and are then awaited together:

```python
await asyncio.gather(progress, *helpers.values(), return_exceptions=True)
```

The same cleanup happens when the lead ends with an error instead of an answer, because it sits in the `finally` block of `run_team`.